**Q: We run our own OpenTelemetry collector. How do I point Claude Code at it from the admin side, and can I drop the user identifier from what it sends?**

Fill in **OTLP endpoint** and the other OTLP fields on the **Telemetry & updates** page of the Enterprise Admin Console, under **Organization settings > Desktop 3P**. Claude Code in the terminal then sends OpenTelemetry data to your collector. **Desktop telemetry export level** has no effect in the terminal, so changing it won't alter what Claude Code exports there.

The identifier is controlled from a different page. On **Appearance**, turn off **End-user attribution**, and the data sent to your collector leaves out `enduser.id`.